**Q: The `k12-lesson-differentiation` skill is Apache-licensed, right? And who holds the copyright?**

Right, it is licensed under Apache-2.0. The copyright has two holders, Anthropic, PBC and Learning Commons, both dated 2026. The license field in the skill's `SKILL.md` file in the GitHub repository anthropics/k12-teacher-skills reads:

```yaml
license: "Copyright 2026 Anthropic, PBC · Copyright 2026 Learning Commons · SPDX-License-Identifier: Apache-2.0. Complete terms in LICENSE and NOTICE."
```

That line points to LICENSE and NOTICE for the complete terms. The repository's README adds that, where noted, its materials were co-developed by Anthropic and Learning Commons.